**Catching the error when someone types too small a limit**

Yusuf, a freelance developer, built a form where a travel agency's staff adjust how much a running itinerary agent may spend. One employee entered a figure below what had already been used, and the page died with a stack trace.

The form updates a session budget, the spend cap in Claude Managed Agents (beta). When the new cap is at or below the consumed cost, the API returns a 400 and the Python SDK raises `anthropic.BadRequestError`. The error type is `invalid_request_error`, and its message reads: "`budget.max_list_cost` must be greater than the session's consumed list cost".

Catch it and ask for a higher figure. Budgets need `anthropic>=0.121.0`, and `amount` is in cents, so `"1"` is one cent:

```python
import anthropic

client = anthropic.Anthropic()
BETAS = ["managed-agents-2026-04-01"]

try:
    client.beta.sessions.update(
        session.id,
        budget={"type": "limit", "max_list_cost": {"currency": "USD", "amount": "1"}},
        betas=BETAS,
    )
except anthropic.BadRequestError as e:
    print("lower rejected:", e.message)
```